**Predicting which connector actions will interrupt you**

Lena, a product manager, wants Claude Cowork to update her project tracker through a connector with few interruptions, and she wants to know which actions would still stop for her. In Auto mode ("Automatically approve"), the result depends on each connector tool's permission:

- "Needs approval": runs without asking, unless an automated check flags the action as risky.
- "Always ask": Claude asks for permission.
- "Blocked": denied.
- "Always allow": runs without asking and without the automated check.

The last setting has one exception. A tool that its connector marks as destructive, such as one that deletes data, is still checked, or Claude asks first. The automated check can miss risky actions, so if Lena wants to approve every "Needs approval" action herself, she should use Manual mode instead.